**First step of the `v1beta1` sandbox move for self-hosted Claude Managed Agents: which GKE version do I upgrade to, and can I undo it?**

The aim of step 1 is a cluster that serves both Agent Sandbox APIs, `v1alpha1` and `v1beta1`. If yours is earlier than 1.36.3-gke.1767000, upgrade it to exactly that version or to a later 1.36 version.

You can't undo a departure from 1.35, because GKE can't return to it. That matters for rollbacks: going back to self-hosted Claude Managed Agents release 0.16.0 or earlier requires GKE 1.35. After this cluster upgrade, that rollback is no longer available, so decide beforehand whether you might need it.